The tail loop is the part of a Go reconnect to a Claude Managed Agents session that reads live events from the stream opened with `StreamEvents`. It skips IDs already in `seenEventIDs` (a map filled from the session's history), records each new ID, dispatches on `event.AsAny().(type)`, and checks `stream.Err()` after exiting.

```go
tail:
for stream.Next() {
    event := stream.Current()
    if _, seen := seenEventIDs[event.ID]; seen {
        continue
    }
    seenEventIDs[event.ID] = struct{}{}
    switch event := event.AsAny().(type) {
    case anthropic.BetaManagedAgentsSessionStatusIdleEvent:
        if event.StopReason.Type != "requires_action" {
            break tail
        }
    }
}
if err := stream.Err(); err != nil {
    panic(err)
}
```